**Q: My understanding is that the initiating-coverage report only carries a condensed income statement and leaves the detail in Excel. Correct?**

No. Task 5 (Report Assembly) of the initiating-coverage skill, in the equity-research plugin of Anthropic's anthropics/financial-services repository, specifies Table 2 as the full income statement. Claude is told to read the entire `Income Statement` tab of `[Company]_Financial_Model_[Date].xlsx` and extract all line items, which run to 40-50 rows. The columns span the historical years 2020A-2024A and the projected years 2025E-2029E, and all margins and growth rates are included. A condensed view does exist, but it is a separate table: the Page 1 Summary Financials.